**A Teams tool in Claude returns 403 "Missing scope". I figured I'd reconnect Microsoft 365 through Claude and approve the new permission there. Will that do it?**

It won't. Once your tenant has approved the Microsoft 365 connector, connecting again through Claude doesn't show the consent screen, so no permission gets added.

The error appears when a tenant consented before `Team.ReadBasic.All` joined the connector's permission set. Claude needs that permission to list the teams a user belongs to. To fix it, have a Microsoft Entra Global Administrator repeat the manual admin consent steps in Microsoft Entra ID.

Repeating consent grants the full current permission set, including write permissions. Any write permissions you revoked on purpose have to be revoked again afterward.